**Largest file size (MB) and file frame size in Inference hooks**

**Largest file size (MB)** is the Inference hooks file size limit, and its default is 30 MiB. It governs how large file frames can grow: these are the upload requests that a Claude Enterprise organization's AI security server receives under the beta file checks. A frame with content is about a third larger than the file, so at the default it can reach about 40 MiB. A file frame without content is small. Lowering the limit doesn't make prompt frames, which carry the conversation transcript, any smaller.